A retail-sector banker is laying out a table that has sales, the number of shops and sales per shop in adjacent rows. She is unsure whether the whole table should share one number style.

It should not, according to Rule 5 of the datapack-builder skill in Anthropic's Investment Banking plugin. When the context is mixed, each metric gets its own appropriate format. The skill illustrates this with a segment analysis:

```
Segment Analysis, 2022, 2023, 2024
Retail Revenue, $50.0, $55.0, $60.0
  Stores, 100, 110, 120
  Revenue per Store, $0.5, $0.5, $0.5
```

Retail revenue and revenue per store measure money, so they use $. The store count counts things, so it uses plain number format without $. Her table follows the same logic: the format is chosen for each metric, even when the metrics sit together.